**"Too many policy files apply" and "Policy files too large"**

**Too many policy files apply; split the change** and **Policy files too large; split the change** are titles that the **Claude Approvals** check can show with **Action required**. They correspond to two limits per pull request: 64 policy files, and 1 MiB in total. The count covers policy files in the changed files' directories and all parent directories, except the root policy file. Split the pull request by directory, or reduce the number or size of those policy files.